`client.beta.sessions.resources` is the Ruby SDK namespace for the attachments of a Claude Managed Agents session (beta) that already exists. Its `add` method takes the session ID first, then `type: "file"` and a `file_id:`. Its `list` method takes the session ID alone. Its `delete` method differs in argument order: the resource ID is positional, and the session comes in the `session_id:` keyword.

```ruby
resource = client.beta.sessions.resources.add(session.id, type: "file", file_id: file.id)
listed = client.beta.sessions.resources.list(session.id)
client.beta.sessions.resources.delete(resource.id, session_id: session.id)
```